**Q: What problem was SEP-1024 actually trying to fix?**

It targeted security vulnerabilities in Model Context Protocol (MCP) clients that let users install a local MCP server with one click. When the proposal was created on 2025-07-22, the MCP specification had no explicit security requirements covering these client-side installation flows. That gap gave malicious actors a way in: they could craft an MCP server configuration, get it to a user through a link or through social engineering, and have arbitrary commands run on that user's system. SEP-1024 is now a historical record of the accepted design, so the current MCP specification governs today's requirements.